**Identifying the former owner of a Claude Security scan project**

Not every ownership transfer of a Claude Security scan project has a former owner: a project may have had no owner at all beforehand. The Claude Compliance API (`GET /v1/compliance/activities`) reflects this by omitting the former owner from the record in that case. Where someone did own the project, their "user_..." ID appears in `previous_owner_id`, an optional field of the `claude_security_scan_project_ownership_transferred` activity.